To get separate RNA and protein objects from a 10x Genomics Cell Ranger CITE-seq run, the features are filtered on the `feature_types` column of `var`. Protein features carry the label `'Antibody Capture'`, and RNA features carry `'Gene Expression'`.

```python
import scanpy as sc

adata_rna = sc.read_10x_h5("filtered_feature_bc_matrix.h5", gex_only=False)
adata_protein = adata_rna[:, adata_rna.var['feature_types'] == 'Antibody Capture'].copy()
adata_rna = adata_rna[:, adata_rna.var['feature_types'] == 'Gene Expression'].copy()
```

In `citeseq_totalvi.md`, part of the scvi-tools skill in Anthropic's Bio-Research plugin, the matrix is first read by scanpy's `sc.read_10x_h5` with `gex_only=False`.